**Q: I'm porting live Claude calls to batches in Java. If the SDK builder offers a method for a setting and my code compiles, that setting is fine in a batch, right?**

Not always. A request in the Message Batches API, which processes Messages API requests asynchronously, can't set any of these four:

- `stream`
- `speed`
- `fallbacks`
- `max_tokens: 0`

The restriction holds even where the Java SDK builder has the method, so autocomplete and a clean compile don't prove that the option is allowed. When you move each call over to `BatchCreateParams.Request.Params`, leave out `stream`, `speed` and `fallbacks`. Also check that no code path passes zero for `max_tokens`. A value such as `.maxTokens(16000L)` is the normal form.